After every turn, a fantasy-football assistant pastes the whole player-stats table back into the prompt, because the file Claude saved earlier is missing on the next request.

Container reuse in the Claude API's code execution tool removes that workaround. Each response in which Claude runs code includes a `container` object, and passing its ID in a later request keeps the created files. In the Python SDK, where `response1` is the earlier response:

```python
response2 = client.messages.create(
    container=response1.container.id,
    model="claude-opus-5-6",
    max_tokens=4096,
    messages=[{"role": "user", "content": "Rank the players in /tmp/stats.csv"}],
    tools=[{"type": "code_execution_20250825", "name": "code_execution"}],
)
```

With `code_execution_20260120` or later and programmatic tool calling (calling tools from within the sandbox), the Python interpreter state persists as well. Claude Haiku 4.5 is the exception: it accepts the newer versions, but neither feature is available there, so they behave like `code_execution_20250825`. Containers expire 30 days after creation.